**Q: Reviewing a teammate's Python code that sends encoded images to Claude. Which keys should the base64 image block have, and what does each one mean?**

Check two levels. The outer content block has `"type": "image"` and a `source` object. Inside `source`, a base64 image in the Claude API has three keys: `"type": "base64"` says that the image is supplied inline, `media_type` names the image format (`"image/png"` for a PNG file), and `data` holds the base64-encoded string.

```python
block = {
    "type": "image",
    "source": {
        "type": "base64",
        "media_type": "image/png",
        "data": image_data
    }
}
```

Note that `type` appears twice with different values: `"image"` on the block and `"base64"` on the source. With the Python SDK, this block belongs in a user message's `content` list passed to `client.messages.create`.